Three document formats work with citations, the Claude API feature that returns the passages supporting Claude's claims: PDFs, plain text documents and custom content documents, which are documents made of content blocks that you supply. Across all three, what Claude can cite is text. Images are not citable, and that limit includes images inside a PDF. The restriction belongs to the feature and holds for all active Claude models.